Marcus builds a research assistant for an engineering firm, and it probes every new server by trial and error: it asks for actions, then data, then templates, and notes which calls fail.

Capability discovery in the Model Context Protocol (MCP), version `2026-07-28`, replaces the probing. Capabilities are the features and operations a client or server supports, and each side declares them differently. The client puts its own in `io.modelcontextprotocol/clientCapabilities`, inside `_meta`, on every request. The server returns its `capabilities` object from `server/discover`:

```json
"capabilities": {
  "tools": {
    "listChanged": true
  },
  "resources": {}
}
```

From these declarations each party learns which primitives the other can handle (tools, resources, prompts) and whether change notifications are available, so unsupported operations are never attempted. Reading the object above, Marcus's assistant knows this server offers tools and resources and can report changes to its tool list.